**Before I sketch an architecture on Claude Managed Agents: what ceilings will a multiagent session hit?**

There are three to design around in multiagent sessions (beta, `managed-agents-2026-04-01`), where a coordinator agent delegates work to subagents.

1. **Roster size.** The roster, meaning the list in `subagents.predefined_agents`, holds up to 20 entries, and at most one of them can be `{"type": "self"}`.
2. **Depth.** Delegation goes one level down. An agent on the roster must not have a `multiagent` field of its own.
3. **Threads.** Each subagent runs in its own child thread, and a session holds at most 25 of them, counting idle ones.

A listed agent can be spawned many times, so the roster size and the thread count are separate numbers. When a long session needs more threads, archive the finished ones.